**From error code to details object: six Claude API beta codes**

A client handling Claude API beta errors can match these six codes to the details objects defined in the Beta reference. The code `ip_not_in_allowed_range` belongs to `BetaIPNotInAllowedRangeErrorDetails`, and `organization_not_enrolled_in_beta` belongs to `BetaOrganizationNotEnrolledInBetaErrorDetails`. For `region_not_supported` the object is `BetaRegionNotSupportedErrorDetails`, and for `remote_sessions_not_enabled` it is `BetaRemoteSessionsNotEnabledErrorDetails`. The remaining two, `request_body_timeout` and `storage_in_use`, correspond to `BetaRequestBodyTimeoutErrorDetails` and `BetaStorageInUseErrorDetails`.